**One model, several names: how platform determines the ID of Claude Haiku 4.5**

A model ID is the string that tells a platform which model a request is for. The string depends on where the request is sent, and Claude Haiku 4.5 shows this clearly because Amazon Bedrock alone accounts for two of its names.

| Where the request goes | Model ID |
| :---- | :---- |
| Claude API | `claude-haiku-4-5-20251001` |
| Amazon Bedrock | `anthropic.claude-haiku-4-5` |
| Amazon Bedrock, `bedrock-runtime` endpoint | `global.anthropic.claude-haiku-4-5-20251001-v1:0` |

The third row is identified most easily by the APIs in use. InvokeModel and Converse are the APIs of the `bedrock-runtime` endpoint, so code that calls either one belongs in that row. There, Claude Haiku 4.5 is addressed in Bedrock style: the familiar `claude-haiku-4-5-20251001` appears in the middle, with `global.anthropic.` before it and `-v1:0` after it. The bare Claude API ID is not the ID for that endpoint, even though it is contained in the longer string.

The second row is shorter and carries no date and no version suffix. It is a distinct ID from the `bedrock-runtime` one, and the two should be stored separately in any application that uses both.

Two pages go deeper. The InvokeModel and Converse integration, with its Bedrock-style IDs, is covered at https://platform.claude.com/docs/en/build-with-claude/claude-on-amazon-bedrock-legacy. The general rules for model IDs, aliases (convenience names) and pinned snapshots (the IDs that aliases resolve to) are on the Model IDs and versioning page, https://platform.claude.com/docs/en/about-claude/models/model-ids-and-versions.